**Questions and Answers: Process, Risk and Change in the Operations Plugin**

These questions concern the Operations plugin in Anthropic's anthropics/knowledge-work-plugins repository. The plugin contains slash commands, which the user invokes, and skills, which are domain knowledge that Claude applies automatically when relevant.

**How is a business process written down?**
The `/process-doc` command documents it as flowcharts, RACI matrices (tables of who is responsible, accountable, consulted and informed), SOPs (standard operating procedures) and runbooks. Typing `/process-doc employee offboarding` and describing the process yields a complete SOP with a flowchart, RACI matrix and step-by-step procedures.

**Is there help for improving a process, not only recording it?**
Yes. The `process-optimization` skill addresses bottlenecks, waste reduction and streamlined workflows.

**Which skill deals with risk?**
Operational risks belong to `risk-assessment`, which identifies, assesses and mitigates them through risk registers, impact analysis and controls. Risk also figures in `vendor-management`, alongside contracts and performance, as part of evaluating, comparing and managing vendor relationships.

**Does change management cover only technical changes?**
No. The `change-management` skill plans and executes both organizational and technical changes, with attention to communication, training and adoption.

**Where do audits and certifications fit?**
They fall under `compliance-tracking`, together with regulatory deadlines and policy adherence.

**What covers budgets?**
Budget is one of four topics of `resource-planning`. The other three are capacity, utilization and forecasting.